A comparison report that blames a migration rule for every difference deserves the same suspicion as one that blames no rule at all. Some differences between a rule-following translation and a native one go the rulebook's way, and those indict nothing, so a finding of "native is wrong" has to remain available. The rulebook is still on trial as defendant and does not act as judge. This stance is set by the stress-test prompt, `prompts/03-stress-test.md`, in Anthropic's Claude Code Migration Kit.